**Q: Our clinic director assumes that anything the Claude for Law School Clinics plugin writes still has to be reviewed by an attorney. Is she right?**

Yes. The README of Anthropic's Claude for Law School Clinics plugin says that every output is a draft for student analysis and attorney review, and that each one is "marked, gated, and logged." The work is divided three ways: the plugin scaffolds it, a student reasons through it, and a supervising attorney reviews it. When the professor sets up the plugin, they choose a supervision model, meaning the way the clinic oversees student work. According to the README, nothing leaves the clinic without going through that model.